Teammates of the seller never get activities logged against them when a call is recorded in Common Room; only people from outside are covered. Email is the key for finding those external attendees, through the `commonroom_list_objects` tool. Someone who has no match is not added automatically: Claude offers to save them using `commonroom_create_object`. This attendee matching is part of the after-call step of call-prep, a skill in the Common Room plugin.